**Questions and answers: Archiving and the smaller tags of the Zoom Meetings API**

These answers follow the Meetings endpoint inventory in the partner-built Zoom plugin, kept in Anthropic's GitHub repository anthropics/knowledge-work-plugins. A tag is a group of related operations.

*How big is the Archiving tag?*
It has 6 operations. That places it behind TSP (8) and Polls (7), and ahead of In-Meeting Features and Tracking Field, which have 5 each.

*Which tags are smaller still?*
H323 Devices, Live streaming and SIP Phone have 4 operations each. Summaries and Surveys have 3 each, In-Meeting Apps and Templates have 2 each, and PAC has 1.

*How are archived files listed?*
Send `GET /archive_files`, whose operation ID is `listArchivedFiles`. For statistics on archived files, send `GET /archive_files/statistics` (`getArchivedFileStatistics`).

*Can an archived file's auto-delete status be changed?*
Yes. `PATCH /archive_files/{fileId}` updates it, under the operation ID `updateArchivedFile`.

*What about the files of one particular meeting?*
One path, keyed by the meeting UUID, serves two methods. GET fetches the meeting's archived files (`getArchivedFiles`) and DELETE deletes them (`deleteArchivedFiles`).

```
GET    /past_meetings/{meetingUUID}/archive_files
DELETE /past_meetings/{meetingUUID}/archive_files
```

*Which call supports local archiving?*
A meeting's archive token for local archiving comes from the operation `meetingLocalArchivingArchiveToken`. Its path uses the meeting ID and sits under `/meetings`, unlike the two calls above.

```
GET /meetings/{meetingId}/jointoken/local_archiving
```